Wyndham Hotels and Resorts is a plugin listed in the Claude marketplace on claude.com under the tagline "Book thousands of hotels." Inside Claude, it lets a user plan a trip, discover new destinations and compare hotels by talking in natural conversation. The booking step happens elsewhere: after exploring options in Claude, the user continues to Wyndham Hotels & Resorts and books directly with the company.